Each time a spreadsheet-cleanup agent saves its work, Claude Opus 5.6 passes a whole table to a `save_table` tool and gets back a one-line confirmation. The Python developer already has old tool replies removed automatically, but the transcript barely shrinks, because the bulk sits in what Claude sent.

The pruning in use is context editing, a beta feature of the Claude API, with the strategy `clear_tool_uses_20250919`, which clears old tool results. Adding the optional `clear_tool_inputs: true` makes it also clear the parameters of the `tool_use` blocks, the blocks in which Claude calls a tool.

```json
{
  "context_management": {
    "edits": [
      {"type": "clear_tool_uses_20250919", "clear_tool_inputs": true}
    ]
  }
}
```

The request uses `client.beta.messages.*` with the beta `context-management-2025-06-27`. Cleared content is removed, not summarized. Claude Opus 5.6 receives no warning before tool results are cleared, so the developer tests that it saves what it needs to memory in time.